**What image appears on an MCP App's Artifacts tile**

The tile that represents an MCP App on Claude's Artifacts page can carry an image chosen by the app's developer, and Claude can display that image again over the app's UI (its view) once a user opens it. To supply it, the developer of the remote connector declares an icon. This is part of designing the view for a tool marked as a global entry point.